**Why some Claude API features store data and others don't**

Some Claude API features cannot function unless something is stored. In those cases Anthropic limits retention to the data the feature technically needs and aims its design at the smallest footprint possible. Other features have no need to keep a customer's prompts or Claude's responses at all. Those are the candidates for zero data retention, or ZDR, though needing no storage means only that a feature might qualify.